**Q: A colleague told me to switch thinking off to save usage, but I can't do that on Claude Opus 5.5. What am I missing?**

Thinking is always on for Claude Opus 5.5, and the same goes for Sonnet 5.5, so you can't turn it off. On those models, choose a lower effort level instead.

Your colleague's tip applies to Claude models that offer a thinking toggle. On those, turn thinking off whenever you don't need Claude's enhanced reasoning. Either move helps you conserve the context window, meaning the information Claude can work with in a single chat, along with your usage limits, which cap how much you can use Claude over time.